**Naming the text that arrives while Claude thinks**

A designer wiring up a live panel for a Claude API chat product needs to know what the panel will hold. If the product follows Anthropic's example for this case, the text that the user watches arriving is a summary of Claude's thinking, with the answer displayed once the summary has been shown. The example sits with the Claude Platform thinking examples and is called "Streaming thinking summaries."